**Checking key health when no event came**

Hearing nothing about a customer-managed encryption key does not prove that it works, because Anthropic can drop or skip webhook events without telling you. Get the list of your organization's keys and run a validation on every one. When a key produced no event and validates with `success`, you can stop there, provided Messages API requests are not failing. These steps are the catch-up procedure for encryption key events, such as `external_key.failed`, in the Claude API's organization webhooks beta.